A teammate's setup checklist for a wedding-planning assistant includes the line "enable data sharing" with no explanation. The developer who inherits the checklist wants to know what gets shared, and with whom, before ticking it off.

The assistant calls Claude Opus 5.6 through Claude Models on Google Cloud (Google managed), which Google operates as part of Agent Platform. With data sharing on, Anthropic has access to the prompts sent to that model and to the responses it returns. Without it, requests to Claude Opus 5.6 fail with a 403 error unless the project is approved for zero data retention. That leaves two paths. A team that accepts the access turns the setting on. A team that needs zero data retention leaves data sharing off and contacts its Google Cloud or Anthropic account team.